**`/je` usage in Anthropic's finance plugin**

The `journal-entry` skill in Anthropic's finance plugin (anthropics/knowledge-work-plugins on GitHub) gives its usage as:

```
/je <type> <period>
```

The `type` argument takes one of five values: `ap-accrual`, `fixed-assets`, `prepaid`, `payroll` or `revenue`. The `period` argument is the accounting period, and the skill's examples of it are `2024-12`, `2024-Q4` and `2024`.